The Anthropic Privacy Center's list of compliance credentials has a defined scope: commercial products such as Claude for Work and the Anthropic API. The list contains a HIPAA-ready configuration, ISO 27001:2022, ISO/IEC 42001:2023 and SOC 2 Type I & Type II. Consumer products such as Claude Free, Pro and Max are covered separately, and the same separate treatment applies when accounts from those plans use Claude Code.